The backlog view is one of the screens specified in the Canopy build plan, the file `prompts/canopy/BUILD_PLAN.md` in Anthropic's archived GitHub repository anthropics/riv2025-long-horizon-coding-agent-demo. Canopy is a JIRA-like project management application. According to the plan, the view is titled "Backlog", and its header carries a sprint planning button that opens sprint planning mode, a filter input for quick filtering by text, and a create-issue button. A group-by dropdown offers None, Epic, Assignee and Priority. Bulk actions appear in the header when items are selected.